For a handover document, a departing IT coordinator at a theater company, Bea, wants two things recorded about the box-office Slack channel: when Claude was first set up there, and which of its settings come from the channel itself and which from another level.

Two read-only attributes of the `anthropic_beta_claude_tag_slack_channel` resource in the Anthropic Terraform provider (public beta) answer her. `created_at` is the time the channel was set up for Claude Tag, by whichever route, so it also covers a channel that was set up outside Terraform and taken over later. It does not change for as long as the channel's `id`, the identifier starting with `slch_`, does not change.

`sources` answers the second question. For each setting, it gives the settings level that the value in `settings` comes from. Both attributes are read-only, so Bea reads them and does not write them in her configuration.